Tired of interruptions, a platform engineer named Owen has allowed all shell commands in Claude Code and written a hook that says yes to everything. One command still stops with `Dangerous rm operation not ruled out`, and he wants to know which setting he missed.

None of his pre-approvals apply here. That reason means the shell may read the command differently than Claude Code parsed it, so Claude Code handles it as a critical-path removal, the same as an `rm` on a protected directory such as the root or home directory. Three things can't approve it: a `Bash` or `Bash(*)` allow rule, the sandbox's auto-allow mode, and a `PreToolUse` hook returning `"allow"`.

The outcome follows his permission mode. If Owen gets a prompt, he reads the command and then approves it. If he gets a denial, he can run the command in his own shell.